**`credential_expires_at` on result messages**

`credential_expires_at` is an optional field on result messages in the Claude Agent SDK for TypeScript, added in version 0.3.318. It tells when the stored claude.ai sign-in in use ends. Because the field is optional, code that reads result messages should allow for it to be absent.